**Mapping OAuth app details onto a new vault credential in Java**

Suppose you hold a token endpoint, a client ID, a client secret, a refresh token and the scopes `channels:read` and `chat:write` for an MCP server. These are the token-refresh settings of a new Claude Managed Agents vault credential (beta). Join the scopes with a space, pass the secret to `clientSecretPostTokenEndpointAuth`, and set everything on the Anthropic Java SDK class `BetaManagedAgentsMcpOAuthRefreshParams`.

```java
BetaManagedAgentsMcpOAuthRefreshParams.builder()
    .clientId("1234567890.0987654321")
    .clientSecretPostTokenEndpointAuth("abc123...")
    .tokenEndpoint("https://slack.com/api/oauth.v2.access")
    .refreshToken("xoxe-1-...")
    .scope("channels:read chat:write")
    .build();
```